**We run Claude Code through Amazon Bedrock. I've opened several sessions and `claude import` still reports it's unavailable. What am I missing?**

More sessions won't change the result. Claude Code enables `claude import` through a feature flag fetched from Anthropic, and it doesn't fetch feature flags in sessions that run through any of these:

- Amazon Bedrock
- Google Cloud's Agent Platform
- Microsoft Foundry
- Claude Platform on AWS
- A Claude apps gateway

With those setups, `claude import` stays unavailable and exits with code 1, printing that it is "not yet available in this build". Set up the configuration by hand instead: add MCP servers with `claude mcp add`, and create the `CLAUDE.md` files, skills and commands, and subagents you want to carry over.